When comments on a user's own Instagram posts need answers, one Claude plugin skill starts by fetching them and leaving out any that already have a reply. What remains is sorted into groups such as praise, criticism, conversation, questions, buyers and keyword requests. According to the Claude marketplace listing, this is the work of comment-replies, a skill in the Saypage plugin.